**Seeing settings source by source from a Claude Code mod**

Merged settings don't tell a mod which source supplied what. To inspect each contributing source separately, a `settings.read` hook (the mod's handler for settings reads) looks at the array `e.layers`. Every element pairs a `source` with its `settings`, and only sources in use that contain settings appear. The order starts at the weakest, `plugin`, and climbs through `user`, `project`, `local` and `flag` to `policy`. Expect no elements at all when running `claude plugin test`, and make sure Claude Code is v2.1.304 or newer before relying on the field.